# Ticket notes: "We were approved, so why isn't ZDR on?"

**Background.** Our product runs on the Claude API, and Anthropic told us that our end customers (the companies that use our product) apply to it directly for zero data retention (ZDR) on Covered Models. We keep a ZDR workspace and a 30-day retention workspace. One end customer wrote in with the question above.

**What I ran.** I retrieved their user profile by ID with the Python SDK and looked at the programs:

```python
import anthropic

client = anthropic.Anthropic()

profile = client.user_profiles.retrieve(profile_id)

print(profile.programs)
```

The `data_retention_exemption` status wasn't `active`, and the response doesn't give a cause. Their requests stayed in the 30-day retention workspace while I went through the checks in order.

**Check 1, application state.** I asked whether the application was in review, declined, or still approved. They confirmed it was approved.

**Check 2, the link.** I asked whether they had linked this user profile to the organization that Anthropic approved. They had.

**Check 3, our setup.** We meet every prerequisite, our admin accepted the Platform Zero Data Retention terms, and the profile's `access_type` is `application`.

**Check 4, escalation.** An approved end customer whose status still isn't `active` goes to our account team, so I asked them to have Anthropic check the user profile.

**Reply to the end customer.** I explained that approval by itself doesn't place their requests under ZDR. ZDR applies only after we move their traffic to the ZDR workspace, which we do when the status reads `active`.